Lena added an argument check to a fake MCP tool in her Claude Code plugin's tests, using `/^(low|high)$/`. The case now scores 0, and its error names that pattern.

In Claude Code plugin evals (`claude plugin eval`), a `/regex/` value in a mock's `expect:` key, which guards tool inputs, uses a small dialect checked when the suite loads. It allows:

* literal characters, `.`, escapes such as `\d`, and classes such as `[a-z]`
* `*`, `+`, `?` and the `{m,n}` forms, each on a single character, escape or class
* an optional `^` at the start and `$` at the end
* the flags `i` and `s` only

A group, alternation, backreference, lookaround or other flag stops the case from loading. Lena's pattern has a group and an alternation. To allow several exact values, she writes a list of literals, `[low, high]`. A pattern such as `/^[a-z]+$/i` stays within the dialect.